**Reading the result of a Bundle target listing**

Code that parses the list of Slack channels and workspaces attached to a Claude Tag Bundle needs two things from the Claude API's reply: the entries and a way to continue. The entries for the current page sit in an array, newest first, and their type is `BetaClaudeTagBundleTarget`. The way to continue is a cursor that is either a string or, once no pages remain, null. In the beta List Bundle Targets endpoint these top-level fields are called `data` and `next_page`.